A script that takes inventory of Agent Skills on Claude Platform may want the full picture or just one kind, such as Anthropic's pre-built Skills without the custom uploads. One endpoint serves both needs. It returns the two kinds of Skill (each a folder of instructions, scripts, and resources for Claude), and a parameter called `source` filters the output by origin. That endpoint is List Skills.